"Close the Summit chair an hour earlier" was the request, yet a ski resort's schedule tool changed the closing time of six lifts. Its Python handler had replaced every `16:00` in the file.

The Claude API text editor tool (`text_editor_20250728`) defines this edit more strictly. A `str_replace` command carries `path`, `old_str` and `new_str`, and it replaces exactly one occurrence. Zero matches is an error, and so is more than one. The handler counts first:

```python
count = text.count(old_str)
if count != 1:
    return {
        "type": "tool_result",
        "tool_use_id": tool_use_id,
        "content": f"Expected one match for old_str, found {count}.",
        "is_error": True,
    }
text = text.replace(old_str, new_str)
```

The `tool_result` with the error text and `"is_error": true` goes back to Claude so that it can recover. Here `text` comes from a `path` already confirmed as inside the project root.